**Is it true that Spellbook doesn't retain data and limits what its agents can edit?**

Yes on both points, according to Anthropic's case study on Spellbook. Zero data retention applies across Spellbook's product, the Claude-powered contract drafting and review tool that works in Microsoft Word. Spellbook also keeps the reach of its agents deliberately narrow: edits are confined to specified paragraphs of a document. The stated purpose of that restriction is to ensure a customer's contract can't leak.